Claude Cowork has uses in both marketing ops and legal work. A marketing ops team can use it to run a weekly review that preps itself. A legal team can use it to answer fast questions on past decisions. Both uses rest on what Cowork is for: handing work to Claude and coming back to results ready for review.